**Worked example: a date in the system prompt meets preserved thinking**

A scheduling assistant calls `claude-sonnet-5-6` through the Claude API and rebuilds its `system` prompt on each request, inserting today's date. A user chats for three turns late in the evening, and each reply includes a thinking block that the app sends back.

Claude Sonnet 5.6 has preserved thinking, so each request returning those blocks gets a prefix check. The check compares each block's prefix, meaning `system`, `tools`, and every message ahead of it. Before midnight nothing differs. After midnight the date in `system` is new, and so the prefix of thinking 1, 2, and 3 has changed. All three blocks become invalid, and the fourth request can fail.

The location of a change determines the damage:

| Action before message 4 | Thinking 1 | Thinking 2 | Thinking 3 | New thinking 4 |
| --- | --- | --- | --- | --- |
| Change `system` or `tools` | invalid | invalid | invalid | valid |
| Edit turn 2's message | valid | invalid | invalid | valid |
| Add an update at the end | valid | valid | valid | valid |

Only thinking that already follows the change is affected. Earlier thinking survives, as does whatever Claude produces later.

The repair is the third row. The app leaves the system prompt exactly as first written and states the new date in a message at the end. The same pattern covers prompts rebuilt for a mode or from instruction files: new values go in the newest turn, and the app's own instructions are appended as a `role: "system"` entry in `messages`. Text that other people can edit is handled differently.